**`--base-dir` for Claude Code self-hosted runners on Windows**

`--base-dir` became a required flag for starting a self-hosted runner on Windows in Claude Code 2.1.229 (August 12, 2026). It must be given explicitly because Windows has no default checkout directory. That release also added support for server-supplied Claude Code hooks in self-hosted runner sessions, which matched the behavior of managed environments.